**Q: We're reviewing Claude's file operations before approving them, and I'd like a mental map. Given a job like "read this", "fix that typo" or "add a README", which command of the text editor tool should I expect?**

The text editor tool (`str_replace_based_edit_tool` in the Claude Messages API) has four commands, and each one matches a kind of job:

| Job | Command |
|---|---|
| Read a file or list what a directory contains | `view` |
| Change text that is already in a file, precisely | `str_replace` |
| Add text at a chosen location in a file | `insert` |
| Write a new file | `create` |

For your three examples, reading a file is `view`, correcting a typo is the precise edit that `str_replace` is for, and a README that doesn't exist yet calls for `create`. The tool is client-side, so your application carries out whichever command arrives.